**Which client namespace and beta string does context editing need?**

*I know I want old tool results cleared from my agent's transcript. I just can't work out where the setting lives in the SDK.*

Context editing on the Claude API is a beta feature, and three pieces set it up:

1. Make the call through `client.beta.messages.*`.
2. Pass the beta `context-management-2025-06-27`.
3. Configure it in `context_management.edits`, giving a strategy type.

For old tool results, that type is `clear_tool_uses_20250919`; `clear_thinking_20251015` clears thinking blocks. Don't substitute `compact-2026-01-12`, which is the beta for compaction, a different feature. On Claude Opus 5.6 and Claude Sonnet 5.6, tool results are cleared with no warning to the model.